**Unique IDs in ASM output**

The field classification guide of the instrument-data-to-allotrope skill (Bio-Research plugin, anthropics/knowledge-work-plugins) says to assign unique IDs to four kinds of items in Allotrope Simple Model (ASM) output: measurements, peaks, regions and calculated values. The IDs should follow a consistent naming pattern, and the guide's example is `INSTRUMENT_TYPE_TEST_ID_N`. With these IDs in place, the data supports bidirectional traversal: a calculated value can be traced to its raw data, and raw data can be traced to all values derived from it.